**Enterprise managed MCP allowlist and denylist in Claude Code**

The enterprise managed MCP allowlist and denylist is a Claude Code feature whose support was added in version 2.0.22. It consists of two lists under enterprise management, one for allowing and one for denying. A separate MCP change came in version 2.0.30, which enabled SSE MCP servers on the native build of Claude Code.